**Removing the line that appears after a pause**

Jonas records programming tutorials. Whenever he steps away for a few minutes and comes back, Claude Code prints a one-line summary of the session, and he has been cutting it out of his videos by hand.

That line is the session recap, and he has two ways to stop it. He can turn off **Session recap** in `/config`, or set `awaySummaryEnabled` to `false` in any Claude Code settings file:

```json
{
  "awaySummaryEnabled": false
}
```

If Jonas likes the recap for everyday work and wants it gone only while recording, `CLAUDE_CODE_ENABLE_AWAY_SUMMARY` is the per-session override. It takes precedence over the `awaySummaryEnabled` key for one session and works in either direction. It can hide the recap when the key leaves it on, or show it when the key turns it off.